An analyst named Wen runs Claude Code in auto mode against two look-alike databases. He wants the classifier that reviews actions in that mode to know which database a query touched.

In Claude Code v2.1.236 or later, a `PostToolUse` hook (run after a tool completes) can return `classifierContext`. This short note about the call's result goes to the auto mode classifier rather than to Claude, for its review of later actions:

```json
{
  "hookSpecificOutput": {
    "hookEventName": "PostToolUse",
    "classifierContext": "This query ran against the staging database, not production."
  }
}
```

The classifier reads the note as information from the application hosting the session, so Wen must never copy untrusted tool output or third-party text into it. He should keep it to a short assertion about that one call, such as where it came from. Unrelated messages or a stream of events don't belong there.